`issuer_id`, `target` and `workspace_id` tie an Anthropic federation rule for GitHub Actions to other resources: a federation issuer (`fdis_...`), a service account (`svac_...`) and a workspace (`wrkspc_...`). An example Workload Identity Federation rule also sets `name`, `oauth_scope` and `token_lifetime_seconds`. The excerpt below leaves out the rule's `match` object, which selects the workflow runs that can authenticate to the Claude API.

```json
{
  "name": "gha-main",
  "issuer_id": "fdis_...",
  "target": {
    "type": "service_account",
    "service_account_id": "svac_..."
  },
  "workspace_id": "wrkspc_...",
  "oauth_scope": "workspace:developer",
  "token_lifetime_seconds": 600
}
```